A stale identity token cannot be traded for an Anthropic access token. If the identity provider is no longer projecting fresh JWTs, or the SDK is not picking up the token file again, the Workload Identity Federation (WIF) exchange can end in `401 authentication_error`, so both are worth checking. Anthropic tolerates 30 seconds of clock skew and rejects anything that expired longer ago. The value it tests for this is the JWT's `exp` claim.